A 40-minute build would outlast the 1800 seconds for which Anthropic's Python example for async tools (Claude Messages API) keeps going once Claude has ended its turn. With nothing finished in that time, the loop exits, whereas a result that arrives in time goes to Claude in a `user` message. The 600-second cap on holding a single `wait` call doesn't govern this period. For tools that slow, raise the idle limit above their longest run. The application constant is `MAX_IDLE_SECONDS`:

```python
MAX_WAIT_SECONDS = 600   # the longest single wait
MAX_IDLE_SECONDS = 1800  # how long to keep going after Claude ends its turn
```